**Still no connection to Google Chrome after restarting**

When reconnecting and restarting haven't brought the Claude in Chrome extension back for Claude Code, the next check is whether the native messaging host configuration exists. Google Chrome users on macOS should look in `~/Library/Application Support/Google/Chrome/NativeMessagingHosts/`, and those on Linux in `~/.config/google-chrome/NativeMessagingHosts/`. Windows users inspect the registry under `HKCU\Software\Google\Chrome\NativeMessagingHosts\` instead. The file you expect to find in the macOS and Linux folders is named `com.anthropic.claude_code_browser_extension.json`, and Claude Code installs it when Chrome integration is first enabled.